A person who wants prose from an AI model, without markdown formatting, might first write "Do not use markdown in your response". Anthropic suggests a different wording for that goal: "Your response should be composed of smoothly flowing prose paragraphs". The second version names the desired result where the first only states a prohibition. It illustrates a formatting method from Anthropic's November 10, 2025 article "Best practices for prompt engineering for 2026": telling the AI what to do instead of what not to do.